**Managed `autoCompactWindow` in Claude Code**

The `autoCompactWindow` key in Claude Code managed settings sets a default that developers can change, either with the `--autocompact` flag or with the `CLAUDE_CODE_AUTO_COMPACT_WINDOW` environment variable. To limit the choice, an administrator sets a value for `CLAUDE_CODE_AUTO_COMPACT_WINDOW` in the managed `env` key. That managed `env` value also overrides the `--autocompact` flag. Desktop sessions and self-hosted runner sessions have their own rule for which value takes precedence.